# Checklist: usage reporting and limits for a new Claude for Government organization

When an organization is added to a Claude for Government tenant, four Admin Console settings on the admin portal's **Config** page shape how its usage is read and managed. Three of them start off.

| Need | Setting | Default |
| - | - | - |
| Organization owners want the analytics connector in Claude Desktop | **Organization Analytics connector** | Off |
| The organization's keys should call the Analytics API | **Analytics API** | Off |
| Tenant administrators want keys that read usage and estimated cost across organizations | **Tenant usage keys** | Off |
| Organization owners should create and edit self-managed seat tiers | **Let organizations manage their own seat tiers** | On |

- [ ] **Connector.** Until **Organization Analytics connector** is on, requests to that connector are refused.
- [ ] **Organization keys.** With **Analytics API** off, requests from the organization's keys are refused. Keys that already exist are still listed and can be revoked.
- [ ] **Cross-organization reporting.** Before saving anything as off for the organization, consider tenant usage keys. Saving **Tenant usage keys** as off there removes the organization from what those keys read, unless the tenant has locked the setting on. Saving **Analytics API** as off for the organization can cause that exclusion too.
- [ ] **Expectations.** Tell organization owners that turning **Tenant usage keys** off does not conceal their usage from tenant administrators.
- [ ] **Tiers and limits.** With **Let organizations manage their own seat tiers** on, owners work with self-managed tiers on the Tiers page alongside the Anthropic-managed ones. With it off, the Users page's **Reset usage limits** action is unavailable too. Organization owners can view this setting but not edit it, so changes go to a tenant administrator.